**Q: I'm new to this. I uploaded a file to Claude's API this morning. Will it disappear when my script ends, or after a day or so?**

Neither happens by default. A file uploaded through the Claude Files API persists until one of two things occurs: you delete it, or it reaches an expiry that you chose to set. The expiry is optional, so a file uploaded without one stays until deleted, and you can keep using its `file_id` in later Messages API requests.

In Python (Anthropic SDK 0.124.0 or later), you set an expiry with the `expires_in_seconds` argument of `client.files.upload`, and you delete a file by its ID:

```python
import anthropic

client = anthropic.Anthropic()
client.files.delete("file_011CNha8iCJcU1wXNR6q4V8w")
```